**Q: We push plugin marketplaces to Claude Code through `extraKnownMarketplaces` in managed settings. They stay put until we update them, and that isn't changing, correct?**

A change was announced. Claude Code 2.1.331 (November 23, 2026) gave notice that in a future release, on or after November 30, 2026, plugin marketplaces in managed `extraKnownMarketplaces` would auto-update by default. The notice set November 30 as the earliest date and named no version.

To opt a marketplace out, add this to its entry in `extraKnownMarketplaces`:

```json
"autoUpdate": false
```

The opt-out works per marketplace, so set it on every entry that you want excluded from automatic updates.